Sometimes Claude keeps calling tools without writing a status note, even though the system prompt asked for progress updates and the Messages API beta setting `thinking.display: "updates"` is on. The fix starts with a counter in your tool loop that tracks silent tool-calling steps. Based on that count, the app asks Claude for an update by sending a turn-scoped system message.